Claude Managed Agents is not covered by Anthropic's legacy zero data retention arrangement (Legacy ZDR). It is a stateful resource, and its session transcripts persist until you delete them, whereas Legacy ZDR generally means prompts and responses are not stored at rest after the API response is returned. One exception exists: with self-hosted Claude Managed Agents, you store the transcripts yourself.